Improving a Claude skill starts with putting it to work on real tasks and watching for places where it struggles or is inefficient. Next comes deciding what should be updated, whether in the SKILL.md instruction file or in the bundled scripts, references and assets. The changes are then implemented and the skill is tested once more. These four steps make up the iteration workflow in Step 6 of skill-creator, a skill in the financial-analysis vertical plugin of Anthropic's GitHub repository anthropics/financial-services.